A developer running a contract-review tool sends the same long playbook as the system prompt on every request. She added `cache_control` last week and wants proof that it does anything. The Claude API reports this on every response, in the `usage` object. With the TypeScript SDK, three fields show how prompt caching handled the input:

```typescript
console.log(response.usage.cache_creation_input_tokens); // tokens written to cache
console.log(response.usage.cache_read_input_tokens);     // tokens served from cache
console.log(response.usage.input_tokens);                // uncached tokens
```

`cache_creation_input_tokens` counts what this request stored, `cache_read_input_tokens` counts what it reused, and `input_tokens` counts the part that was not cached. She sends the same playbook twice and checks the second response. A nonzero `cache_read_input_tokens` there confirms a cache hit, meaning the stored prompt prefix was reused.